**Q: If one custodian's mailbox is missing, I assumed the litigation-legal `/chronology` skill would have Claude fill the hole with a quick web search. Isn't that what it does?**

That assumption is mistaken. The `/chronology` skill in Anthropic's litigation-legal plugin has a rule called "No silent supplement." It applies when coverage for an era of the matter is thin: fewer documents than expected for a claimed time window, a custodian mailbox that isn't accessible, or a production that hasn't landed. In those cases Claude is told to report what was found and stop. Filling gaps from web search, public record search or model knowledge about the matter is barred unless Claude asks first. The skill gives its reason this way: "A lawyer decides whether to accept lower-confidence sources; the skill does not decide for them."